Five engineers share a rotation, and their tech lead worries that the guidance given to their incident agent will drift if anyone can change it without a record. Anthropic's Continuous Integration team handles this with version control. As Sachin Malhotra described in his August 18, 2026 article about Claude Tag, the standing instructions for the team's on-call Claude are written in markdown files as skills and committed to a GitHub repository. This lets multiple teammates iterate on them, and changes are managed just as code changes are. The repository holds key information such as routing instructions and policies, along with a log of lessons learned that forms part of a self-improvement loop. Per-turn instructions during an incident are given separately, through Claude Tag in the on-call Slack channel.